**A teammate told me Claude's shell-command tool is still experimental and pointed me at `bash_20241022`. Is that what we should build on?**

No, that information is out of date. The bash tool on Claude Platform has stable status, and its current version is `bash_20250124`, which needs no beta header. Put that string in the `type` field of the tool definition:

```json
{"type": "bash_20250124", "name": "bash"}
```

The `bash_20241022` version your teammate mentioned works only with the October 2024 Claude Sonnet 3.5 model, which is retired. Requests using it need the `anthropic-beta: computer-use-2024-10-22` header, and the SDK exposes it only in its beta namespace. New integrations should use `bash_20250124`.